The `use-case-triage` skill, which belongs to the privacy-legal plugin in Anthropic's claude-for-legal repository, counts inferred data and derived attributes when deciding whether an activity needs a privacy assessment. If an activity generates inferred data about individuals, such as a behavioral score or a predicted preference, Claude is told to treat the inferred attribute as personal data for triage purposes. The skill warns: Don't let "we're just computing a score" obscure what the score represents.